In a music library app, a Claude agent has a function called `sync` described as "Handles playlists." In practice it overwrites the stored playlist with a new track list. The developer wants Claude Managed Agents to judge per call whether it may run.

That is the `auto` value of `permission_policy` on a custom tool, a tool the app itself executes. `auto` relies on the tool's name and description, so the description should say what the tool changes. "Handles playlists" hides the overwrite. A clearer definition:

```json
{
  "type": "custom",
  "name": "replace_playlist_tracks",
  "description": "Overwrite a playlist's tracks with the given list, removing tracks not listed.",
  "input_schema": {
    "type": "object",
    "properties": {
      "playlist": { "type": "string" },
      "tracks": { "type": "array", "items": { "type": "string" } }
    },
    "required": ["playlist", "tracks"]
  },
  "permission_policy": { "type": "auto" }
}
```

The app must check `evaluated_permission` before running a call. If the overwrite can't be undone, `always_ask` is recommended.